**Q: We keep pretty much our whole sales life in Zoho CRM, so I figured that once it's hooked up to Anthropic's Small Business plugin it covers email, scheduling and revenue numbers too. Is that how it works?**

No, its role is narrower than that. The plugin's CRM-of-record reference, a shared file setting out how skills read the one CRM a business relies on, lists four things that Zoho CRM holds: contacts, leads, deals and activity. It then states that Zoho CRM is not a substitute for a mail connector, a calendar or a revenue source. A skill can read deal fields such as `Deal_Name`, `Stage`, `Amount` and `Closing_Date` from Zoho, but the reference does not count the CRM as the business's source for revenue, mail or scheduling.